# Troubleshooting: the flagged message's text is not where you expected

**Applies to:** Get Review Item, the beta Compliance API endpoint on the Claude API that returns a message Anthropic flagged for review.

**Symptom:** this call returns 200, but your code cannot find the model's reply.

```bash
curl https://api.anthropic.com/v1/compliance/review/items/$ITEM_ID \
    -H 'anthropic-version: 2026-10-21' \
    -H "Authorization: Bearer $ANTHROPIC_API_KEY"
```

**Check the nesting.** The name `content` occurs at two depths. `details` (type `message`) contains `content`, `content_unavailable_reason`, `message_id` and `model`. `details.content` is a wrapper of type `create_message` holding `request` and `response`. The reply's blocks are one level further, in `details.content.response.content`, because `response` is a full Message object:

```json
"content": [
  { "citations": null, "text": "Hi! My name is Claude.", "type": "text" }
],
"role": "assistant",
"stop_reason": "end_turn",
"type": "message"
```

That Message can also include `id`, `container`, `context_management`, `model`, `stop_sequence`, `usage`, `incomplete_content` and `input_transformations`.

**If `details.content` is null,** read `content_unavailable_reason`. The type `not_captured` means no copy of the message was stored, and `stored_copy_unavailable` means a copy was stored and can't be returned.

**If only `response` is null,** no response was stored, for example because the client disconnected.

**If thinking blocks are missing,** that is expected. Both `request` and `response` are returned without thinking blocks or unpublished fields. For a user's message from an Anthropic app such as Claude Code, `system` in the request is a placeholder.